Sampling, the Model Context Protocol (MCP) feature that lets servers request LLM completions from the client, has its request and message types deprecated by SEP-2577 (created 2026-04-14, Final). `CreateMessageRequestParams` holds the parameters for `sampling/createMessage`, and `CreateMessageRequest` is the server-to-client request. `CreateMessageResult` is the result of a sampling request, and `CreateMessageResultResponse` is the JSON-RPC response wrapper. `SamplingMessage` is one message in a sampling conversation, while `SamplingMessageContentBlock` is the content block union for such messages. None is removed during the deprecation period.